**Reading the responses: what each CMEK Admin API call tells you**

Three Admin API calls put a customer-managed encryption key (CMEK) to work on Claude Platform, and each returns something you should read before moving on. This Python SDK example uses an AWS KMS key.

```python
client = anthropic.Anthropic()

external_key = client.organization.external_keys.create(
    display_name="<friendly-name>",
    geo="us",
    provider_config={"type": "aws", "kms_arn": "<key-arn>"},
)
print(f"id: {external_key.id}")

validation = client.organization.external_keys.validate(external_key.id)
print(f"status: {validation.status}")
print(f"error: {validation.error}")

if validation.status == "success":
    workspace = client.organization.workspaces.update(
        "<workspace-id>", external_key_id=external_key.id
    )
    print(f"external_key_id: {workspace.external_key_id}")
```

**After create.** The body is `{"type": "external_key", "id": "ekey_<id>", "display_name": "<friendly-name>"}`. The piece to keep is `id`, since the second and third calls both take it. For a Google Cloud or Azure key, the documented call still passes `display_name` and `geo="us"`; `provider_config` is the only part that differs by provider.

**After validate.** A passing key yields `{ "type": "external_key_validation", "status": "success", "error": null }`. The other outcome is a `status` of `failure`, and then `error` says why. The `if` statement above holds the script back from attaching in that case.

**After attach.** The first argument to `workspaces.update` is the workspace ID, which starts with `wrkspc_`. In the response, `workspace.external_key_id` names the key now attached. The request can also be refused.

Treat that last call differently from the first two. An attachment can't be undone, and if the key is later deleted, Anthropic has no way to recover the data it protects.